Route setters at a climbing gym plan new walls with an assistant on Claude Mythos 5.1. Its request function regenerates the instructions and tool definitions on every call, then inserts a "holds in stock" note that it removes again on the next turn.

Claude Mythos 5.1 has preserved thinking, so the Claude API runs a prefix check on returned thinking blocks, and a change to `system`, `tools`, or an earlier message invalidates the thinking after it. Two habits of an append-only integration fit here. One is to build `system` and `tools` a single time for each conversation and send that same copy with every request. The other is to place each update in a new message at the end of the conversation and leave it there, so the stock note stays in the history once sent. The remaining habit is returning assistant turns exactly as the API produced them.